**The "From Hardcoded to Environment Variables" migration**

"From Hardcoded to Environment Variables" is a migration pattern in plugin-dev's authentication reference for MCP (Model Context Protocol) servers in Claude Code plugins. It has five steps:

1. Add the environment variable to the plugin README.
2. Update the configuration to use `${VAR}`.
3. Test with the variable set.
4. Remove the hardcoded value.
5. Commit the changes.

The header before and after the change:

```json
"Authorization": "Bearer sk-hardcoded-token"
```

```json
"Authorization": "Bearer ${API_TOKEN}"
```